**How to work with the Claude Code panel in VS Code after 2.1.333**

These steps cover features that Claude Code 2.1.333 added to its VS Code extension.

1. **Try the new look.** Use the `claudeCode.newLook` setting, then reload. The panel's new appearance applies only after the reload.

2. **Handle a held message.** A message from another session can be held until you decide what to do with it. The panel now offers three buttons for such messages: Deny, Deliver and Always deliver.

3. **Recover a rejected session.** If the Claude apps gateway no longer accepts your session, the error includes a Sign in link. Follow it from there.

4. **Check which model replied.** When a fallback model answers, a note appears in the conversation.

5. **Read the note before approving an overwrite.** If Claude writes over a file that the editor can't show, both the diff tab and the permission prompt carry a note about it.

6. **Watch for MCP input requests.** An MCP (Model Context Protocol) server may ask for input that the panel cannot show. Earlier versions declined such a request silently, and 2.1.333 displays a notice.

7. **Navigate with a screen reader.** Support improved across the panel. Permission cards, session lists, attachments, plugins, the agent map, dialogs and menus now have names, headings and announcements.